To get accruals, roll-forwards, allocations, draft journal entries, variance commentary, and a close report ready for review, a fund's finance team can have Claude follow the team's own month-end checklist, saved as a skill. Claude draws on the administrator's extracts together with the firm's books or shadow books, and the team reviews what it produces. Anthropic describes this workflow in its guide "The AI investment firm" under the name "Preparing the month-end close for review".